The Braze connector for Claude lists two read tools for content blocks and two for email templates:

```
get_content_blocks
get_content_block_info
get_email_templates
get_email_template_info
```

Both areas also fall under the connector's limited write support, through `create_content_block` and `create_email_template`, so content blocks and email templates each have read tools and a create tool on the marketplace listing.